**Editing prompts externally, toggling MCP servers and changing tool inputs in Claude Code**

Writing a prompt in the system's configured text editor became possible in Claude Code on October 8, 2025, through the Ctrl-G shortcut. On that date shell commands in bash mode could also be completed with tab, and an MCP server could be switched on or off with an @mention or in `/mcp`. Hook authors got a way to alter a tool's inputs as well, using PreToolUse hooks. Version 2.0.10 delivered all four.